Copying a working tool definition seemed the quickest way to give a football-statistics chatbot web access. The developer duplicated one, kept its name and example inputs, changed the type, and the request to `claude-sonnet-5-5` was refused.

The Claude API's browser use tool is a client toolset: a single Anthropic-defined entry that gives Claude 27 member tools by default, all executed by the application. Client toolsets don't support several options, so the entry fails with `invalid_request_error` when it has any of these:

- a `name`
- `strict: true`
- `input_examples`
- `defer_loading` on the entry itself
- a code execution caller in `allowed_callers`

Removing the leftovers leaves a valid item for the Messages API `tools` array:

```json
{ "type": "browser_toolset_20260801" }
```

`defer_loading` is accepted one level down, in a member's `configs` value, provided all enabled members have the same value.